Halfway through a first prototype of a wedding-seating planner, a developer tries to start a Claude Managed Agents (beta) session by passing it a model and a system prompt directly. The plan for later prompt tweaks is to make a fresh configuration each time.

Both ideas run against the required order. An agent must exist first: `POST /v1/agents` holds `model`, `system`, `tools`, `mcp_servers` and `skills`, and it is called once. Each run then calls `POST /v1/sessions` with a reference to it:

```
agent: "agent_abc123"                  // latest version
agent: {type: "agent", id, version}    // pinned version
```

Later tweaks go through `POST /v1/agents/{id}`. An update that changes the agent creates a new immutable version, and running sessions stay on the version they pinned. For an agent managed with `ant apply`, edit its file and re-run instead, since an outside update makes the next `ant apply` refuse to run.